**Q: We manage all accounts centrally. How does identity work for Claude Cowork, and can we vary capabilities by team?**

Claude Cowork uses SAML or OIDC for sign-in and SCIM for provisioning. On Enterprise plans, custom roles let admins scope capability by group. This follows a requirement that Anthropic Deputy CISO Jason Clinton sets for any agent environment in "Zero risk isn't the job: a CISO's guide to agentic AI": identity comes from the organization's identity provider (IdP). An agent's identity has to be issued and revoked in the same place where the organization already issues and revokes everything else, and the organization's existing groups serve as the unit of policy.